Letting one SPIRE-managed service call the Claude API with its existing identity starts by telling Anthropic where the trust domain's OIDC discovery document lives; registering that URL creates a federation issuer. Next, you pick out the service by its SPIFFE ID in a federation rule. The service then sends its signed identity token, a JWT-SVID, to the token-exchange endpoint that Anthropic operates. This sequence is Workload Identity Federation (WIF) with SPIFFE.